**Claude Fable 5.2 bolted my feature onto a messy module instead of restructuring it. Is it bad at refactoring?**

Look at what your prompt says about who owns the code before drawing that conclusion. Anthropic tested Claude Fable 5.2 on small coding tasks, and when the prompt was silent on ownership, two tendencies showed up. The model added to the structure that was already there, and it reported nearby problems instead of fixing them.

Your result matches the first tendency. What the prompt says about ownership matters to this model, so state who owns the code. The finding comes from small coding tasks and describes a tendency, so confirm the effect on your own work.